A vineyard wants to screen what its cellar database sends back to Claude for outdated vintage notes. The developer searches each tool approval request for that output and finds only the query.

Inference hooks, which requires Claude Enterprise, splits the two. A tool call frame gives the AI security server each call's arguments, never its result. The result arrives only when it is sent back to Claude, in a later prompt frame (the request carrying the conversation transcript), normally as a `tool_result` block. The output check belongs in the prompt frame handler.

Two exceptions limit that check. In Claude Code and Cowork, a result that arrives while Claude is working on something else can come in a `text` block of a `user` message, so those blocks need scanning as well. Some results are also replaced by a placeholder or left out, and the server won't see their content.